**The full workflow lifecycle at Tines**

Building and iterating a workflow, running it operationally in the background, and monitoring its health over time make up the full lifecycle that Stephen O'Brien described in an Anthropic customer case study. Supporting teams across all of these stages is, in his account, what it means to power the world's most important workflows. O'Brien leads the Product team at Tines, and he gave this as Tines' mission.